Which request path do the data handling eligibilities for citable search content on Claude Platform refer to? The feature, search results, lets Claude cite text that you send in `search_result` blocks. It is HIPAA eligible, and it is eligible for zero data retention apart from the restrictions on Covered Models. A single endpoint is listed as applicable for these two statuses, namely `/v1/messages` with a `search_results` source.